Authenticating with vaults is how Claude Managed Agents, a beta product on Claude Platform, handles credentials that differ from one user to the next. The developer registers per-user credentials, and the moment for doing so is when sessions are created. A session that will pursue an outcome, a described end result graded against a rubric, can take this route when it needs a particular user's credentials.